**Briefing: team uses Anthropic proposed for the Claude.ai analysis tool**

*Subject.* The analysis tool was a Claude.ai feature, announced on October 24, 2024, that let Claude write and run JavaScript code. Anthropic presented it as building on Claude 3.5 Sonnet's coding and data skills.

*Method.* Anthropic said that with the tool Claude worked more like a real data analyst when users needed precise, verifiable answers from data such as CSV files. Claude could clean the data, explore it and analyze it one step at a time until it arrived at the correct result, instead of depending on abstract analysis alone.

*Example uses.* Anthropic offered five examples of how the tool could expand capabilities across teams. Each pairs an upload with the result Anthropic said Claude would deliver.

| Team | What it uploads | What Anthropic said Claude would do |
|---|---|---|
| Marketers | Customer interactions across the full funnel | Surface opportunities to improve conversions |
| Sales teams | Global sales data | Provide country-specific performance analysis |
| Product managers | Customer engagement data | Help inform sprint planning and development priorities |
| Engineers | Performance logs from various servers | Identify areas for better resource utilization |
| Finance teams | Monthly financial data | Create a financial dashboard to convey key trends and inform decision making |

*Status.* Anthropic stated on November 5, 2025 that the analysis tool was being replaced by more powerful code execution capabilities.